# Decision guide: ZDR or HIPAA readiness for the Claude API

**What does each arrangement do?** Zero data retention (ZDR) means customer prompts and responses are not stored at rest once the Claude API has returned its response, apart from what is needed to comply with law or combat misuse. HIPAA readiness takes a different approach: data can be retained, with safeguards that protect protected health information (PHI). The lists of features they cover are not the same.

**Does an organization that handles PHI need both?** No. HIPAA-ready API access is designed as an alternative to ZDR for such organizations and gives access to supported features with the privacy and security protections that HIPAA requires.

**One organization or two?** HIPAA readiness is enforced for the whole organization. Workloads that have nothing to do with HIPAA might receive `400` errors if they share that organization. Put them in a separate one.

**Does a successful response mean that a feature is covered?** It does not. A feature that is not HIPAA eligible remains outside HIPAA readiness whether the request succeeds or returns a `400` error, so PHI must stay out of it.

**How is HIPAA readiness turned on?** For an eligible organization, an organization admin opens the Data privacy page in the Claude Console (`platform.claude.com/data-controls/privacy`), reviews Anthropic's standard BAA and executes it. An organization that requires a negotiated BAA contacts the Anthropic sales team.

**Does either choice rule out all retention?** Neither does. Anthropic may keep data where the law requires it or where its automated trust and safety systems have flagged it. Inputs and outputs of a flagged chat or session may be retained for up to 2 years.